**Q: A colleague told me that fsi-strip-profile handles charts differently for one-pagers and longer decks, with tables preferred on the one-pager. Is she right?**

She is. The fsi-strip-profile skill, part of the investment-banking plugin in Anthropic's anthropics/financial-services repository, gives Claude separate instructions for the two cases.

Multi-slide profiles should include 2-3 actual PptxGenJS charts, PptxGenJS being the library that builds the slides. Placeholder divs and static images are never allowed as substitutes.

Single-slide profiles should present financials in tables, which the skill considers more space-efficient. A chart may be added to a single slide only if it replaces the table, and never in addition to it.